Filters on an uncreated project tag key, meaning a key that the organization hasn't created, produce two opposite results in Claude Platform's Usage and Cost Analytics API (beta header `analytics-usage-cost-2026-08-24`). A value on such a key matches nothing, so no rows come back. An empty entry on such a key matches all usage. Grouping by an uncreated key is handled differently and returns a `400` error.